Four Claude Code interface preferences cannot be set through a `settings.json` file, since Claude Code disregards their keys there. They belong in the global config file, `~/.claude.json`. Showing Claude's last response in the external editor is `externalEditorContext`. The `←` shortcut to agent view is `leftArrowOpensAgents`. The pull request badge in the prompt footer is `prStatusFooterEnabled`. Conversation previews in terminal desktop notifications are `showNotificationPreviews`, available from v2.1.348.